**I've excluded a few commands from Claude Code's sandbox in my settings. What happens to them when the sandbox is switched on but can't actually run?**

Claude Code 2.1.309 changed this case. While the sandbox is enabled but cannot run, a command that your settings exclude from the sandbox asks before it writes to any of the sandbox's write-list paths.

In that same situation, the unsandboxed fallback is refused. Both behaviors are described for the state where the sandbox is enabled yet unable to run, so an excluded command touching a write-list path in that state will bring up a prompt before the write happens.